**`forward_user_identity` (apps gateway setting)**

`forward_user_identity` is an opt-in apps gateway setting on Anthropic upstreams, added in Claude Code 2.1.233. It sends the signed-in user's identity as headers, so that a proxy behind the gateway can attribute spend per user. The same release improved the gateway's error forwarding: 400/413 errors from Vertex, Foundry and Claude Platform on AWS upstreams began carrying the upstream's own message, which fixed a bug with auto-compact on the apps gateway.